# Organization Webhook Endpoints in the Claude API: Retrieving One by ID

The Claude API has a beta kind of webhook endpoint whose owner is the organization itself. Such an endpoint is represented by the `BetaOrganizationWebhookEndpoint` object, and what sets it apart is ownership: it belongs to the organization as a whole, and no single workspace inside that organization holds it.

To read one of these objects, a client calls the Get Organization Webhook Endpoint operation:

```
GET /v1/organizations/webhooks/{webhook_endpoint_id}
```

Because the API is in beta, the call must carry the header `anthropic-beta: webhooks-2026-10-07`.

The operation has a single path parameter. `webhook_endpoint_id` is a string containing the ID of the webhook endpoint to fetch, and it can be at most 2048 characters long.

A successful call returns the `BetaOrganizationWebhookEndpoint` object. The example `200` response shows nine fields:

- `id`
- `name`
- `description`
- `url`
- `enabled_events`
- `state`
- `disabled_reason`
- `created_at`
- `updated_at`

One group of organizations cannot use this feature. Organization webhook endpoints are not available to organizations that have HIPAA readiness enabled, so for them the retrieval operation described here is not an option.